`buying-committee`, a skill in the Humantic AI plugin for Claude, maps and manages the group of people who decide on a deal. It covers how each person thinks, where they will agree and clash, and who to approach in what order. The skill also addresses how to equip a champion and who is missing. Humantic AI, Inc. makes the plugin.